**Adding a second workspace to a bucket already in use**

Lena's job-board company has one workspace that polishes résumés and has been writing to the company's bucket for months. She attaches a second workspace, for interview practice, to the same bucket, sends a few test requests, and sees fresh objects appear. She nearly marks the task done.

Those objects aren't evidence. Under Enterprise Frontier Safeguards (EFS, in beta) on Claude Platform, customer-owned storage keeps a workspace's Sealed Safety Data in your own bucket, and the usual way to confirm a change is to look for new objects. When another workspace already sends data to that bucket, new objects don't show that the change for the newly attached workspace took effect.

Lena's next step is to ask her Anthropic account team before she sends real traffic to the interview-practice workspace.